Sofia has a custom skill called `/fix-issue` and hopes to review her branch and fix ticket 123 in one line of Claude Code. She types:

```text
/code-review /fix-issue 123
```

A review starts, but her skill's instructions never load.

This is how `/code-review` reads its arguments. Without `ultra` (the argument for the cloud review), Claude Code treats everything after the effort level and flags as the review target, even when that text starts with another command name. So `/fix-issue 123` becomes target text, and `/fix-issue` isn't loaded as a second stacked skill.

A target is meant to be a pull request number, a branch name, a file path or a Git revision range, as in `/code-review src/auth`. Sofia should keep that position for a real target and run `/fix-issue 123` as a separate command.